**`CLAUDE_CODE_HIDE_CWD`**

`CLAUDE_CODE_HIDE_CWD` is a Claude Code environment variable that, set to `1`, hides the working directory in the startup logo. It is useful for screenshares or recordings where the path would expose your operating system username. Set it in the shell before launching `claude`, and it lasts for that terminal session.

```bash
export CLAUDE_CODE_HIDE_CWD=1
claude
```